**Troubleshooting Claude profile and username problems**

These entries cover Claude profiles and usernames, which are in beta on Ultra plans and which you set up at claude.ai. Profiles aren't available in Claude Mobile.

**"Create Claude profile" doesn't appear, or the account can't choose a username right now.**
Your plan may not support usernames, or an organization you belong to may not. If Claude asks you to switch to your personal account, make the switch and try again.

**The username you typed isn't available.**
Someone may be using it or may have used it before. It may also be reserved, too close to another username, or against the rules. Pick a different one. Certain usernames need a quick check so that they reach the right person, so if you're asked to verify one, follow the steps shown or contact support. For a name you believe you should have, such as your own name, your brand, or a fan or parody name, support will review a request, but no username is promised.

**"Your profile is private. Making it public isn't available for your account."**
Public profiles may not be supported by your plan or in your region. They require a Pro, Max, or Ultra plan. Your username is still yours to keep.

**"Your photo can't be used on a public profile."**
Select another photo and try again.

**A message says something can't be shown on your profile.**
Anthropic checks profile names, bios, links, photos, and collection names against its rules. Enter something different in place of the rejected item. If you think the rejection is a mistake, contact support.